`new AnthropicGoogleCloud()` raises an error in a TypeScript tool that drafts captions for a wedding-photography studio. The Google sign-in succeeded and the project variable is present, so the developer wonders what else is missing.

The client, currently in beta, talks to Claude Models on Google Cloud (Anthropic managed), Anthropic's own Claude API reached through a Google Cloud project. It needs a workspace ID, which becomes part of the request URL. The developer supplies it through the environment:

```bash
export ANTHROPIC_GOOGLE_CLOUD_WORKSPACE_ID="wrkspc_..."
```

One setting lifts the requirement: a base URL given in `ANTHROPIC_GOOGLE_CLOUD_BASE_URL`. When there is no workspace ID and no base URL, the client raises an error. Two groups of routes work without a workspace ID: organization-level routes, whose paths start with `/v1/organizations/`, and user profile routes at `/v1/user_profiles`. Caption drafting uses `client.messages.create(...)`, which is in neither group.